**Zoom Virtual Agent surveys and transcripts: are those nested under the engagements path?**

No. In the Report tag of the Zoom Virtual Agent (ZVA) API, surveys and transcripts each have their own path directly under `/virtual_agent/report/`, without an `engagements` segment. One GET request gets ZVA surveys and has the operation ID `GetZVASurveys`. The other gets ZVA transcripts and has the operation ID `GetZVATranscripts`.

```
GET /virtual_agent/report/surveys       GetZVASurveys
GET /virtual_agent/report/transcripts   GetZVATranscripts
```

These are two of the five Report operations listed in the Virtual Agent reference of the Zoom plugin for Claude, a partner-built plugin in anthropics/knowledge-work-plugins. Both paths are relative to `https://api.zoom.us/v2`.